The last line of a handover note for a crowdfunding site's campaign-copy helper reads: "I think we're on the no-retention plan? Also, some old jobs might need wiping." The new maintainer has two open questions and no idea whom to ask.

Both lead to the same person: the organization's Anthropic account representative. To learn whether the organization has legacy zero data retention (Legacy ZDR) on the Claude API, the maintainer can read the contract terms or ask the representative to confirm it.

The old jobs are a separate matter. Features that are not ZDR eligible, such as batch processing (`/v1/messages/batches`) or the code execution tool (`code_execution`), retain data under their own documented policies even when Legacy ZDR is in place. The account representative is also the contact for discussing deletion options for data held by these non-ZDR features.